**The Microsoft 365 switch in the + menu**

The **Microsoft 365** entry in the **+** menu of a Claude Desktop chat turns the Claude for Government Microsoft 365 connector on. After a member switches it off in an earlier chat, or disconnects the connector, it stays off in new chats, and Claude says it can't reach Outlook, OneDrive, SharePoint, or Teams. To restore access, the member opens **Plugins > Connectors** (**Customize > Connectors** on earlier versions), selects **Connect** if it shows, and then turns on **Microsoft 365** in the **+** menu of a new chat.